Yuki builds reporting tools for an accounting office. Her date-and-time function accepts a format string, but most calls are fine with the usual year-month-day layout. She wants Claude to know that the argument can be left out, and what applies in that case.

Two JSON Schema keys in the Claude tool specification's `input_schema`, the part describing the arguments, cover this. The `get_current_datetime` tool uses both:

```python
"input_schema": {
    "type": "object",
    "properties": {
        "date_format": {
            "type": "string",
            "description": "A string specifying the format of the returned datetime. Uses Python's strftime format codes.",
            "default": "%Y-%m-%d %H:%M:%S"
        }
    },
    "required": []
}
```

The `"default"` key gives `date_format` the value `"%Y-%m-%d %H:%M:%S"`. The `"required"` list is empty, written `[]`, so the tool has no mandatory argument. Yuki keeps `date_format` under `"properties"` and simply leaves its name out of `"required"`.